**Link your Claude organization button (Linked billing, beta)**

Anthropic's "Link your Claude organization" button belongs to Linked billing, a feature of Claude Platform OAuth in which a customer approves an app and the customer's Claude organization pays for the Claude API usage billed to it. Anthropic documents four parts of the button: its HTML, CSS, colors and logo. They are published at https://platform.claude.com/docs/en/manage-claude/oauth-apps/buttons#linked-billing. Claude Platform OAuth is a Beta Service, so endpoints, parameters and behavior can change during the beta, and it might not be suitable for production use.